While `/claude-api migrate` edits code for a newer Claude model, it states each change and the reason for it. The subcommand, part of the `claude-api` Agent Skill, also flags prompts that might behave differently on the target model: length-control, tool-triggering, subagent and instruction-following prompts. At the end it gives the developer a checklist of things to verify personally, typically integration tests, prompts that control length, and new cost and rate limit baselines.